In late June 2025, a training manager at a logistics company was drafting a memo on new tools. She had read that apps made with Claude could now have AI built into them, and her director asked whether this was a finished release or still an early one.

The accurate answer was beta. When Anthropic announced the feature on June 25, 2025, it stated that the ability to embed AI capabilities directly into artifacts "is available in beta." Artifacts are the shareable apps, tools and games that Claude creates from a described idea, and embedding AI turns them into interactive, AI-powered apps, such as a flashcard app whose users choose a topic and generate their own cards. Her memo recorded the capability with its beta status and the June 25, 2025 date.